**Revoking the token even after a crash in Claude Code Action**

Token revocation placed inside `run.ts`, the single entrypoint of Claude Code Action, would not run if that process crashed. That matters for the GitHub App token, which the action obtains early and revokes afterwards, and the same problem applies to SSH signing cleanup. The CLAUDE.md of anthropics/claude-code-action lists this token lifecycle among the things that will bite a contributor. Each of the two tasks is therefore its own `always()` step in `action.yml`.